**Names, subjects and senders that stay visible in Claude**

A blocked file's name can still appear in file listings and search, and so can the subject, sender, and date of a blocked email. Four kinds of Microsoft 365 content fall outside the block altogether: Teams messages, calendar events, transcripts, and SharePoint pages. These are limits that Anthropic stated on November 18, 2026 for sensitivity label blocking, the Claude Enterprise public beta in which organizations pick Microsoft Purview sensitivity labels whose files and email Claude won't read.